`templates/subagent_response.schema.json` in Anthropic's single-agent-loop-kit defines the response shape shared by every subagent that the main agent calls as a tool. The object holds four things: the conclusion, the data the conclusion was based on, the actions the subagent took, and its confidence or caveats. Events meant for the UI are not part of this object and travel on a separate channel. Step 4 of the kit's skill is where the schema is applied.